`demand-intake` is a skill in the litigation-legal plugin of Anthropic's claude-for-legal repository that collects the context for a demand letter but does not draft the letter. Drafting belongs to a different skill, `demand-draft`. The two steps are intentionally separate, and the stated reason is to let counsel pause before drafting for business input, for a consult with outside counsel, or for insurance tender.